A high school computer science teacher has cloned a demo in which Claude operates a computer and a browser. She wants a guided first session before showing it to students, and she does not know which command to start with.

Anthropic's claude-quickstarts GitHub repository includes a guide for this case. The `first-run` skill, a file of written instructions for Claude, lives at `computer-use-best-practices/.claude/skills/first-run/SKILL.md`. It guides a new user through their first computer-use agent run in three phases: an environment check, one safe browser-only task, and then opening the trajectory viewer, which shows what the model saw.

The demo is a reference implementation for instructional purposes only, and it targets macOS only. Its README strongly discourages running the agent outside a virtual machine and says to use a disposable macOS VM.